Sending a user-role event, of any kind, is how a long Managed Agents session carries on when it runs on Claude Platform on AWS. Consider an agent working through a large refactor with nobody replying to it: it can proceed alone for no more than 6 hours. At that point the session needs reauthentication, and the application that owns it should be ready to supply the event.